**Custom tool metadata never arrives**

Hye-jin added a custom `category` key to the `_meta` that her MCP server declares for each tool, hoping to group tools in her TypeScript Agent SDK app. The key never shows up, and she is searching for a setting that lets it through.

Claude Code withholds it. On `McpServerStatus`, the SDK type that reports a server's status and tools, the `_meta` of each `tools` entry contains only the `ui` object and the `ui/resourceUri` string from what the server declared. `ui/resourceUri` is an older top-level spelling of `ui.resourceUri`. Every other `_meta` key is withheld, so `category` can't reach her app as a top-level `_meta` key.

Two conditions apply to `_meta` itself. It requires Agent SDK v0.3.280 or later. Claude Code also sends it only when the `capabilities` array of the `system` message with subtype `init` lists `mcp_tool_ui_meta_v1`, which developers don't turn on themselves.